Handling `input_transformations` correctly takes two habits. The field is the Claude Messages API's beta report on dropped or failed thinking blocks (header `thinking-binding-controls-2026-08-01`). First, ignore any entry whose `type` or `reason` your code does not recognize, because later checks add values. Second, when streaming, read the array from the `message` object in the `message_start` event. A second copy arrives in the final `message_delta` in one case only: after a server-side model fallback in the middle of the stream.